`client.completions.create()`, the Text Completions method that called `/v1/complete`, is removed in the `anthropic` Python SDK 1.x. The `Completion` types and the `anthropic.HUMAN_PROMPT` and `anthropic.AI_PROMPT` constants went with it, and the removal also applies to `AnthropicBedrock`. Each call has to be ported to `client.messages.create()`. This port is the one non-mechanical change in the upgrade from 0.x to 1.x.